On a small game studio's team, people work in different ways: one programmer lives in the terminal, another prefers her code editor, and a third runs scripted jobs. Their lead, Hana, wants to know whether one fix for sessions that stall awaiting approval will reach everyone.

Claude Code's `permissions.denyInsteadOfPrompting` setting, which denies a tool call that would have waited at a permission prompt and lets the turn continue, covers these setups. It works in terminal sessions, `-p` runs, the VS Code extension, local desktop sessions, subagents, and agent teams.

There is a version condition: the setting is available from Claude Code 2.1.319. Hana asks each teammate to confirm that their installation is 2.1.319 or newer before relying on it.